**Q: I set `time_bucket_width` on my usage query out of habit. Do I need it if the goal is a total for each Linked billing customer?**

Remove it. To have the Usage and Cost Analytics API return one row per user profile, group by `user_profile_id` and nothing else, and don't send `time_bucket_width`. The recipe is the same on the usage endpoint and the cost endpoint.

Expect gaps when you match the result against your customer list. A profile gets a row only if it had usage within the time range, so an idle customer won't appear at all. Linked billing is part of Claude Platform OAuth, a Beta Service whose parameters and behavior can change.